A release manager runs nightly scripts that call Claude Code without an interactive session. After updating, she opens the list of past conversations to continue yesterday's work and notices that the scripted runs have vanished from it.

This is intended. Claude Code 2.1.90 changed the `--resume` picker so that it no longer shows sessions created by `claude -p` or by SDK invocations. Her interactive conversations are the ones to look for there.

Two permission changes in the same release may also affect her team. The `.husky` directory was added to the protected directories in acceptEdits mode. And two commands, `Get-DnsClientCache` and `ipconfig /displaydns`, were removed from auto-allow, so they are no longer permitted automatically. The reason the changelog gives for that removal is DNS cache privacy.